Priya is the Owner of her game studio's Claude organization and has just linked the studio's own GitHub server to Claude Code. She tests the link once and is puzzled that the result mentions another check she never asked for.

That extra check is part of testing a GitHub Enterprise Server (GHES) connection, which Claude Code supports on Team and Enterprise plans. The second test connects to the GHES instance the way Anthropic-hosted cloud sessions do. Priya may see either of two messages about it. `Connection test passed, but a second test failed.` means that, if her instance sits behind a firewall, she should allow all of Anthropic's outbound IP addresses, since the second test can use different addresses than the first. `Connection test passed, but a second test could not run.` calls for another attempt in a few minutes.